Leila, an event planner, starts a task in the Claude tab of Claude Desktop on third-party (3P) without attaching her team's shared folder, yet Claude quotes a venue contract stored there. She asks IT how that happened.

The folder is listed in `allowedWorkspaceFolders`, the managed setting that controls what users can attach. In a task in the Claude tab, Claude can also read the listed folders without the user attaching them. In Auto mode, Claude can change files there too, unless the entry's `mode` is `ro`. To keep the contracts unchanged in such tasks, the administrator marks the entry read-only:

```json
[{"path": "/Volumes/Shared/Contracts", "mode": "ro"}]
```

The allowlist doesn't limit local MCP servers, which run as the user, so any such server on Leila's machine falls outside this setting.